One user describes a bug fix and receives code with an explanation. Another describes a lighthouse in a storm and receives a video of that scene. A third requests a document, directs edits to any part of it, and steers the text to any subject. The outputs differ, yet in each case the end customer chose what to ask for. Claude Platform, which classifies offerings as promptable or non-promptable, lists these three products, the coding assistant, video generator, and open-ended drafting tool, as promptable.